**Wrong platform package or reinstall: choosing the repair in VS Code**

An extension package made for another platform leaves the Claude Code VS Code extension without a bundled program built for your computer. The sign of that case is an error that states which build the extension contains, and the remedy is the package made for the build the error names. When the error is silent about what the extension contains, go to the editor's Extensions view and reinstall Claude Code there. Both paths resolve the error that reads, on Linux x64 for example, `The Claude Code program for this computer, the Linux (linux-x64) build, could not be found.`